**First time setting up the Claude Code Base Action here. Where in GitHub do I actually put my Anthropic API key?**

It goes in a repository secret. Open your repository's Settings, navigate to "Secrets and variables" → "Actions", and click "New repository secret". Name the secret `ANTHROPIC_API_KEY` and paste your Anthropic API key as its value. Once it is saved, the workflow step that runs `anthropics/claude-code-base-action` can pass the key by referencing the secret under that same name:

```yaml
anthropic_api_key: ${{ secrets.ANTHROPIC_API_KEY }}
```

The key itself then never has to be committed to the repository.